**Changing the gateway config after deploying Claude apps gateway on AWS**

Editing `gateway.yaml` for a Claude apps gateway deployment built from the anthropics/claude-code AWS example cannot be followed by a push under the old tag, since tags in its ECR repository are immutable. The image has to be rebuilt and given a new tag. Operators who use `setup.sh` get this automatically, because it applies tags shaped `<version>-cfg<sha8-of-gateway.yaml>`. Those using the Terraform module then point the deployment at the rebuilt image by bumping the `image_tag` variable.